**How an archive request names its Workspace in the Claude API**

The Workspace to be archived is chosen in the URL of the request: its ID goes between `/v1/organizations/workspaces/` and `/archive`. That slot is the string path parameter `workspace_id`, the only path parameter of the Claude API's Archive Workspace endpoint. Besides the ID, a caller may add the string header `anthropic-version`, and the endpoint treats that header as optional.

```
POST /v1/organizations/workspaces/{workspace_id}/archive
```